`display_name` is the only required body parameter of the beta Claude Tag Create Bundle request, `POST /v1/organizations/claude_tag/bundles`. It sets the name of the Bundle, which is a named set of access that Claude can use in Slack. The value is a string on a single line, up to 200 bytes in UTF-8, and it cannot be blank. Another Bundle can have the same name. A body with this parameter alone is enough:

```json
{
  "display_name": "display_name"
}
```